"Contact support" sometimes appears in Claude under Settings > Account instead of a "Delete account" button. When you see it, you need to reach out to the Support team and request assistance with deleting the account. Deleting a Claude account is permanent and ends access to saved chats, so export any data you wish to keep beforehand.